Enterprise Data Controls (beta) gives organizations on Claude Platform a way to disable Anthropic Human Review, the review of automated safety findings by Anthropic's team, while staying on Anthropic-managed storage. Two other platforms work differently. On Claude Platform on AWS, and on Claude Models on Google Cloud (Anthropic managed), Anthropic Human Review can be turned off only by using Enterprise Frontier Safeguards, which lets an organization bring its own storage and do its own review.